**How Vertex AI base URL changes the effect of Google credentials**

On Google Cloud's Agent Platform, the effect of a managed Google variable on Claude Code depends on the Enterprise Admin Console's **Vertex AI base URL**. If that field is blank or holds Google's own service address, in-app sign-in is neither offered nor used once the computer's managed settings contain `GCE_METADATA_HOST`, `GCE_METADATA_IP`, `GOOGLE_APPLICATION_CREDENTIALS`, or `METADATA_SERVER_DETECTION` with the value `assume-present`. If the field holds a different address, the first three variables stop Claude Code from using the console connection, while `METADATA_SERVER_DETECTION` leaves in-app sign-in working.